To let users put questions to a book, a paper, a set of documentation or a podcast transcript, a developer can embed the whole text in Claude's prompt. Similarly, complete long-form material that contains images can be placed in the prompt with no rise in response latency, according to Anthropic. The company lists both of these as uses for prompt caching, its feature for caching reusable context across API calls.